Two teammates want a tidier slash menu in Claude Code. Aiko wants all the prompt-based skills that ship with the product gone, while Luis is bothered only by one of them, `/loop`.

These are bundled skills, such as `/code-review`, `/batch`, `/debug`, and `/loop`, and two settings cover the two wishes. Aiko sets `disableBundledSkills` to `true`, which turns bundled skills off:

```json
{ "disableBundledSkills": true }
```

Luis leaves the rest alone and hides a single skill by setting it to `"off"` in `skillOverrides`, with the entry `"loop": "off"`.

Aiko will find one leftover. The `/doctor` setup checkup can still be typed when `disableBundledSkills` is on. She can hide it with a `skillOverrides` entry of `"doctor": "off"` or by setting the `DISABLE_DOCTOR_COMMAND` environment variable.